A woman who runs a small candle shop keeps guessing how much wax and how many jars to order, and the orders she does send never show up in her books. The `restock` skill in Anthropic's Small Business plugin (small-business in the anthropics/knowledge-work-plugins GitHub repository) covers that whole path. It computes sales velocity, meaning how fast each item sells, and a conservative stockout date per item. It then sizes the reorder, drafts the purchase order (PO) and the vendor email, and stages a matching entry so the bill can be checked against the PO when it arrives. The skill states that no PO is sent and no vendor is emailed without her approval. In Claude Code she installs the plugin with:

```bash
claude plugin marketplace add anthropics/knowledge-work-plugins
claude plugin install small-business@knowledge-work-plugins
```